`resets_at`, `utilization` and `raw` are fields of `RateLimitInfo`, the rate limit state that the Python Agent SDK attaches to a `RateLimitEvent` message. `resets_at` is the Unix timestamp at which the rate limit window resets. `utilization` is the consumed fraction of the limit, between 0.0 and 1.0. Both are optional and default to `None`. `raw` contains the full raw dict from the CLI, including fields that the dataclass doesn't model.

```python
# Excerpt of the RateLimitInfo dataclass
resets_at: int | None = None
utilization: float | None = None
raw: dict[str, Any] = field(default_factory=dict)
```